**Two labels for private addresses in the Inference hooks connection test**

A private address can produce either of two messages when a Claude Enterprise organization runs **Test connection** against its AI security server. If the URL's host is itself a private or internal IP address, the result is "Private or internal IP", which also covers IPv6 addresses and `localhost`. If the hostname resolves to a private address, the result is "Transport error", the same label given to failed DNS resolution, TLS handshakes and connections. A URL that doesn't pass the structural check gets "URL rejected", and the remedy is `https://` on port 443.